**Escalating a Connectors Directory submission**

After submitting a remote MCP server or MCP App to Claude's Connectors Directory, an author may need to raise the matter with Anthropic directly. Status and reviewer comments are visible at claude.ai/directory/manage, and reviews by a person, which some submissions receive, take a time that depends on queue volume. When an escalation is called for, the channel is email, and the address is `mcp-review@anthropic.com`.